**Why a custom per-edit rule may never fire**

Fifty is the maximum number of custom rules loaded for the security check that follows each file edit in Claude Code, so a longer list is not loaded in full. A second cause is the expression itself: regexes that appear prone to catastrophic backtracking are skipped. Both limits come from the security-guidance plugin and apply to the rules in `.claude/security-patterns.yaml`, `.claude/security-patterns.yml`, or `.claude/security-patterns.json`.